**Q: I keep mixing this up. When I want to jump ahead in FHIR search results, do I count from zero or from one? I've seen what look like two different parameters for it.**

There are two parameters, and they count differently. The pagination reference in the fhir-developer skill, which ships in Anthropic's Claude for Healthcare plugin, describes `_offset` as a starting index that is 0-based, with a default of 0. It describes `_page` as an alternative to offset that takes a 1-based page number, with a default of 1. An offset names the position of the first result you want, while a page number names a whole page. The reference's sample link to the next page uses the offset form:

```
https://fhir.example.org/Patient?name=Smith&_count=10&_offset=10
```